On Monday morning, a support lead at a tutoring platform wants two things: a view of which schools were registered most recently, and a closer look at one school that reported a wrong detail.

Two read endpoints of the beta User Profiles API cover these needs. A user profile is the record through which a platform registers one of its end customers. The list endpoint returns the user profiles in the caller's organization, newest first by default, which puts the recent registrations at the top:

```
GET /v1/user_profiles
```

The get endpoint fetches one profile by its ID so that the details stored for it can be checked:

```
GET /v1/user_profiles/{user_profile_id}
```

The support lead scans the list for the newest schools, then puts the complaining school's ID in place of `{user_profile_id}` to see what is stored.